**Sending Anthropic SDK spans to a provider of your choice**

Spans from the Anthropic SDK go by default to the OpenTelemetry tracer provider your application registered, meaning the object that makes spans and forwards them to an exporter. You can pick the recipient explicitly, as this Python client does:

```python
# provider is an OpenTelemetry TracerProvider
client = Anthropic(open_telemetry={"tracer_provider": provider})
```

The key doing the work is `tracer_provider`. Go has `option.WithTracerProvider()`, Rust has `OpenTelemetry::tracer_provider()`, C# has `AddSource("com.anthropic.sdk.csharp*")`, and TypeScript, Java and PHP have `tracerProvider`.